A developer whose conversations on the Claude API have grown long may want the early turns condensed without writing a summarizer. The feature for this is compaction, currently in beta. Claude produces the summary server-side, and that summary stands in for the older part of the conversation. No summarization code of the developer's own is needed for the condensing step.